**Thinking of running a node delete to get rid of a stuck `Terminating` sandbox pod on our self-hosted Claude Managed Agents cluster. Any reason not to?**

The order is wrong. Power off the node's machine first, and delete the node only after that. Powering off is what stops the pod's code, which can run with no time limit on a node that isn't `Ready`.

Consider the side effects before you do it. Powering off ends the node's other pods too, and their commands can run again. All of the node's sessions wait until the node is repaired or deleted. Take this route when the pod still shows `Terminating` after you've ended its processes and you can't wait.